**Q: If we push Claude Code managed settings, is an allowlist in there final, or can engineers add to it?**

Managed settings are deployed by the platform team via mobile device management (MDM) or the admin console. An engineer's own settings files, project files, and `--settings` values can't override a value set there. Lists are the catch: Claude Code normally adds entries from an engineer's own settings to a managed list. Separate keys stop those entries from widening the managed permission rules, network domains, readable paths, and MCP server list:

```json
{
  "allowManagedPermissionRulesOnly": true,
  "sandbox": {
    "network": { "allowManagedDomainsOnly": true },
    "filesystem": { "allowManagedReadPathsOnly": true }
  },
  "allowManagedMcpServersOnly": true
}
```

This excerpt shows only those keys. How the settings are delivered also matters and has limits of its own.